A budget analyst reviewing her agency's technology spending sees that little money is left for new projects after the old systems are paid for. A rewrite that began long ago has stalled, and she wants to know whether anything could get it moving.

Anthropic says the pattern is widespread: most government IT spending goes toward keeping old systems running. It offers Claude as a way to retire that technical debt. By Anthropic's account, Claude reads legacy codebases, documents them, and rewrites them in modern languages.

Anthropic claims two results from this work. Stalled modernization moves again, and budgets shift from maintenance to new outcomes. The second claim is the one that bears on the analyst's numbers.